Diego leads a mobile team and built a helpful release-notes plugin with `claude plugin init`. It shows up in all of his own projects, yet teammates who clone the app's repository don't have it.

The cause is the location. `claude plugin init` writes the Claude Code plugin to the personal skills directory, `~/.claude/skills/`, which every project on Diego's machine shares and which isn't part of the repository.

To make a plugin load for everyone in one repository, he creates the same layout himself at `<project>/.claude/skills/<name>/`, including the `.claude-plugin/plugin.json` manifest:

```text
<project>/.claude/skills/release-notes/.claude-plugin/plugin.json
```

Loading from that location isn't unconditional. Claude Code applies specific conditions to plugins shared through a repository, so Diego should check those conditions before telling the team the plugin is ready.